**Session usage includes workflow model requests**

Session usage in Claude Managed Agents (beta) counts the model requests that dynamic workflow runs make, and those requests count toward the session's budget as well. A dynamic workflow run is work the agent spreads across many threads. The run's own events hold no usage figures, so they can't tell you what the run consumed. Each thread of the run reports its own `usage`, and that is where the numbers for a run are found.